**The `env` block in Claude Code managed settings**

The `env` block of a Claude Code managed settings file carries the variables that point developer machines at an organization's LLM gateway, the service that receives Claude Code's model requests and forwards them to a provider. An administrator pushes the file by MDM, registry policy, or configuration management:

```json
{
  "env": {
    "ANTHROPIC_BASE_URL": "https://llm-gateway.example.com"
  },
  "apiKeyHelper": "/usr/local/bin/get-gateway-key"
}
```

Conditional gateway variables, such as `ANTHROPIC_CUSTOM_HEADERS` for a gateway that requires a tenant or routing header, belong in that same block. The `apiKeyHelper` setting, a command that fetches the gateway key, sits beside `env` at the top level.